Open beta is a way Anthropic launches new products for interacting with Claude. According to Anthropic, releasing a product in open beta allows it to do three things: experiment, iterate, and hear feedback from users. Anthropic gives this explanation as part of its approach to user safety, in which it also describes experimenting with additional safety features to mitigate harm.